**Finding out why a Daily brief source was unreadable**

When the agent cannot read one of its inputs, the evidence is a `session.error` event, such as `mcp_authentication_failed_error` with `github` named in it. There is no need to wait for the next scheduled morning to see this. In the Daily brief quickstart for Claude Managed Agents, those events are printed along with the state store's run records and the agent's final message by `scripts/run.sh`. Watching a session as it happens is done with `ant beta:sessions connect <id>`.